Shift leads at a bakery chain press a button to get the gist of the overnight handover notes. The notes are text files that a Model Context Protocol (MCP) server publishes as resources, and the developer currently pastes their contents into the prompt string.

To let Claude read such a resource inline, the Anthropic TypeScript SDK offers `mcpResourceToContent()`. Read the resource by URI with the connected MCP client, then place the converted value in the message's `content` array beside the instruction, and send it through the beta Messages method:

```typescript
import { mcpResourceToContent } from "@anthropic-ai/sdk/helpers/beta/mcp";

const resource = await mcpClient.readResource({ uri: "file:///path/to/doc.txt" });
await anthropic.beta.messages.create({
  model: "claude-opus-5-6",
  max_tokens: 1024,
  messages: [
    {
      role: "user",
      content: [
        mcpResourceToContent(resource),
        { type: "text", text: "Summarize this document" }
      ]
    }
  ]
});
```

Expect `UnsupportedMCPValueError` from `mcpResourceToContent()` when the Claude API doesn't support the value, for instance an unsupported MIME type.